When a Claude API response carries a property that is not documented, a Ruby program can still get at its value. Take the object returned by the call, for instance the `message` from `anthropic.messages.create`, and index it with the property's name as a symbol. In the Anthropic Ruby SDK this square-bracket lookup works for unknown fields, so an undocumented property named `my_undocumented_property` is read like this:

```ruby
message[:my_undocumented_property]
```